Signals on a Claude API task are counts that the model sees: a task budget for tokens, a last-call message for calls, and the elapsed time for seconds. The model can pace itself to them, but neither the API nor the application's code enforces them. For that reason a signal alone doesn't hold when a call stalls. It works best together with a stop that the code or the API enforces, such as a task timeout behind the elapsed-time clock.